An IT lead at a translation agency has been reviewing her developers' code by hand to check that one project's requests use only the US option for where inference runs. She would rather set that limit once, on the project's Workspace.

The Claude API's Update Workspace endpoint (`POST /v1/organizations/workspaces/{workspace_id}`) accepts a `data_residency` object, the data residency configuration for the workspace. Inside it, `allowed_inference_geos` sets the permitted inference geo values. It takes either a list of specific geos, drawn from `"global"` and `"us"`, or the string `"unrestricted"`, which allows all geos.

```json
{
  "data_residency": {
    "allowed_inference_geos": ["us"],
    "default_inference_geo": "us"
  }
}
```

Here the list permits only `"us"`. The `default_inference_geo`, used when a request omits the geo, must be a member of such a list, so it is `"us"` too.